How Claude Code changes the way financial services firms develop software is the subject of a deep dive presented jointly by two groups inside Anthropic: its technical leaders and its own internal finance team. The session is offered on demand as a webinar, and its title is "Claude Code in Financial Services: From Analyzing Data to Modernizing Legacy Systems."